A greeting-card company tests an agent that saves slogans to files through its shell. Lines such as "Congratulations!Best wishes" worry the developer, since a shell can read an exclamation mark as a request to recall an earlier command.

When she starts a local worker for a self-hosted Claude Managed Agents server, an empty `histchars=` prevents this. The shell behind the worker's `bash` tool then doesn't treat `!` as a reference to its command history. `HISTFILE=/dev/null` adds that the shell neither reads nor writes a history file.

```bash
histchars= HISTFILE=/dev/null INPUTRC="$HOME/.config/cma/worker.inputrc" \
  ant beta:worker poll --workdir "$HOME/cma-workspace"
```

The `INPUTRC` file, created beforehand along with the working directory, contains `$include /etc/inputrc` and `set disable-completion on`, which stops completion from consuming tab characters. Together, the three settings make the shell run each command as the agent wrote it. This worker is meant for a local experiment only.